A contractor has forked a repository, edited one of its scripts, and wants to confirm that nothing broke. Her client has not yet given her an API key.

For the single agent loop kit (anthropics/single-agent-loop-kit on GitHub), the missing key is no obstacle, since the tests need no API key. She runs them with:

```bash
python3 -m unittest discover tests
```

The tests cover three things: the scripts, the reference loop, and an offline run of both versions of the support-desk example. The reference loop is the small single agent loop in `reference_loop/loop.py`, and the two versions of the example are the before (`app/`) and the after (`single_loop/`) in `examples/support-desk/`.